**Q: Every item on my recs is explained individually, but I have a nagging sense that the pile gets bigger each month. Does Anthropic's finance plugin say anything about looking across periods?**

It does. The reconciliation skill in Anthropic's finance plugin says to track the totals of reconciling items over time in order to identify growing balances, and it lists four checks. Compare total outstanding items with the prior period. Flag the total if it exceeds the materiality threshold. Flag the number of items if it is growing period over period. Finally, identify recurring items that appear every period, since these may indicate a process issue. The checks cover both the amount outstanding and the count of items, so growth in either one can be caught.